**Refactoring Recipe: Deleting Hand-Built Message Assembly from a C# Batch Job**

Consider a nightly job that streams from the Claude API, shows nothing on screen and stores each reply. Its first version appended text deltas (the incremental pieces of a streamed reply) to a buffer, stitched tool inputs together and tracked the stop reason and usage in separate variables. All of that code duplicates work that the C# SDK performs, since the final `Message` it builds already contains content, tool inputs, stop reason and usage.

**Decide whether events matter.** The SDK has two ways to obtain that `Message`. Code that must react to events uses `.CollectAsync(aggregator)`, and code that wants the end result alone uses `.Aggregate()`. A given stream gets one of them, because each pass over it sends a new request. Nobody watches this job, so `.Aggregate()` fits.

**Remove the loop, the buffer and the tracking variables.** What remains is short, with `client` as the job's existing SDK client:

```csharp
using Anthropic;
using Anthropic.Helpers;
using Anthropic.Models.Messages;

var parameters = new MessageCreateParams
{
    Model = "claude-opus-5-6",
    MaxTokens = 64000,
    Messages = [new UserMessageParam { Content = "Write a haiku" }]
};

Message message = await client.Messages.CreateStreaming(parameters).Aggregate();
```

The `MessageCreateParams` object passed to `CreateStreaming` carries the model `claude-opus-5-6`, a `MaxTokens` of 64000 and one user message, which stands in here for the job's real prompt. The three `using` lines (`Anthropic`, `Anthropic.Helpers`, `Anthropic.Models.Messages`) are the same ones that begin the SDK's aggregator example.

**Check for a leftover loop.** An `await foreach` left above the `.Aggregate()` call would make the job send two requests per item.